A developer speeding up a recipe-planning app rearranges a Claude API prompt so that static content comes first for prompt caching, and plans to ship it untested because it looks like mere plumbing. That move changes the prompt, so it needs checking on an eval, a set of test tasks that scores the app's answers.

The rule covers all three kinds of Claude API latency lever. Tradeoffs such as effort or model choice need an eval, loop and output changes need one, and so do request and display settings (caching, streaming and thinking display), even though they aim to leave capability unchanged. The eval also settles disagreements. If a feature's general documentation advice points one way and a specific latency method points another, the developer should note the conflict, test on meal-planning tasks and follow the result.